**Review checklist: trust boundaries Claude Code tightened in August 2026**

Use these questions when reviewing how a Claude Code setup handles input from outside the current session.

1. **Does anyone start `claude agents` in unfamiliar directories?** Version 2.1.225 (August 8, 2026) gave `claude agents` a workspace trust prompt for untrusted directories, the same behavior `claude` already had.

2. **Are skills synced from claude.ai in use?** Version 2.1.228 (August 11, 2026) hardened them in three ways. They stopped shadowing local commands or MCP prompts. Their descriptions were sanitized and labeled. On your machine, their bodies no longer ran `!` commands or expanded `@` files, so a synced skill that depended on either needed another approach.

3. **Do any sessions run with bypassed permissions?** Such sessions can be targets of cross-session messages, which are messages sent by another Claude Code session. The `crossSessionInbound` and `dialogExpiry` settings arrived in 2.1.224 (August 7, 2026), and with them a message bound for a bypassed-permissions session was held for your approval. Other sessions received their messages automatically.

4. **Are sandbox credential-masking options in a place where they take effect?** The options added in 2.1.224 were honored only from user, managed, or `--settings` settings, and they needed `network.tlsTerminate`. Match each option to the credential it was built for:

| Credential | Options |
|---|---|
| Structured env values | `extract`, `onExtractNoMatch` |
| JWTs | `decode: "jwt"` with `maskClaims` |
| AWS SigV4 re-signing | `awsPairs`/`sigv4` |